**`inferenceTokenWarningPercent` (Claude Desktop, third-party deployments)**

`inferenceTokenWarningPercent` changes the point at which Claude Desktop warns a person about token use. It takes a value from 1 to 100. The warning came with v4.29.0 (2026-10-27) for third-party deployments and appears in Cowork, Chat and Code. Without a changed percent, it shows once a person has used 75% of the token limit set with `inferenceMaxTokensPerWindow` and `inferenceTokenWindowHours`. When the limit itself is reached, the text reads "Token limit reached" and the warning cannot be closed.